**Private CA on your sign-in server? Extend the bundle**

When an MCP tunnel route in Claude Enterprise targets an `https://` authorization server whose private certificate authority (CA) isn't in the proxy's image, supply a bundle containing that CA without removing existing ones. Mount it in the proxy's container and set `upstream.tls.ca_file` to it. A public CA, or one added to the image, calls for `upstream.tls.include_system_cas` set to `true` instead. Dots in these names mark nested keys. Edit `config/mcp-proxy.yaml` on Docker Compose or `gateway.config` in chart values. Because every route uses these settings, add to any existing `upstream` key and retain other servers' configuration.